The operations manager at a landscaping firm keeps a spreadsheet of every add-on the staff use, with a column for its parts and another for any outside site it reaches. A colleague wants a tool that draws a new company emblem, so she needs to fill in a row.

The tool is Logo Generator, a plugin in the Claude marketplace. Under "What's included," its listing names two components. The first is Logo Generator Megascenes, which connects to megascenes.com. The second is brand-mark-drawing-megascenes, which is for use when a person wants a finished vector brand mark.

She enters both component names in the parts column and writes megascenes.com, beside Logo Generator Megascenes, in the column for outside sites. She also notes that the plugin saves its drawings in the user's MegaScenes library.